**Server-side filter for rate limit listings? Tired of discarding everything that isn't a model.**

Use the optional `group_type` query parameter. Both list endpoints of Claude's Rate Limits API, the organization one and the workspace one, accept it and restrict the response to a single category. For models, pass `model_group`. With the Python SDK and Admin API credentials:

```python
client = anthropic.Anthropic()

for entry in client.organization.rate_limits.list(group_type="model_group"):
    print(entry.group.type, entry.models)
```

Six values are valid: `model_group`, `batch`, `token_count`, `files`, `skills`, and `web_search`. Three of them (`token_count`, `files`, and `skills`) return an empty `data` list, because neither endpoint returns limits for the Token Counting API, the Files API, or the Skills API.